The last entry of `messages` is what an AI security server should read in an Inference hooks tool call frame (Claude Enterprise only). It is the `assistant` message Claude just produced, with any `text` blocks and one `tool_use` block per listed call, in the model's order. The protocol may later place earlier messages before it. History is omitted because the prompt frame sent before that model call carried it. Where set, `session_id` is identical on both frames; each has its own opaque `request_id`.

```python
latest = frame["messages"][-1]
calls = [b for b in latest["content"] if b["type"] == "tool_use"]
```